**Q: I need a realistic fixture for unit tests. What exactly comes back from the Claude API if `max_tokens` is left out?**

You get HTTP 400 with a body of this shape (the ID is an example value):

```json
{
  "type": "error",
  "error": {
    "type": "invalid_request_error",
    "message": "max_tokens: Field required"
  },
  "request_id": "req_011CSHoEeqs5C35K2UUqR7Fy"
}
```

Mind the nesting when you write assertions. The outer `type` is simply `"error"`. The specific type, `invalid_request_error`, and the message, `max_tokens: Field required`, both live inside the `error` object. The `request_id` field is not in there with them: it sits at the top level, next to `error`. A fixture that flattens these levels would let a parser pass its tests and then read the wrong fields on real responses.